**Using Claude Managed Agents on Amazon Bedrock from Ruby**

Teams that write Ruby and want Claude Managed Agents on Amazon Bedrock got SDK support on 2026-12-01. On that date the client also became faster at decoding large streaming events, and the `storage_not_ready` error code was added. The version that delivered these three changes was 2.16.0 of the Anthropic Ruby SDK (anthropic-sdk-ruby).